Kwame, a support engineer, is sketching where requests travel in a sample repository assistant. His question is simple: which component actually talks to GitHub, the agent itself or something else?

In the communication flow diagram of the Observability Agent, a Claude Agent SDK recipe in Anthropic's claude-cookbooks repository, it is something else. The GitHub MCP server stands between the agent and the GitHub API. The agent sends "Request data" to the MCP server; the MCP server sends "Fetch info" to the API, and the API's "Return data" goes back to the MCP server:

```mermaid
    participant MCP as GitHub MCP
    participant API as GitHub API

    MCP->>API: Fetch info
    API-->>MCP: Return data
```

No arrow in that diagram joins the agent and the API directly. On Kwame's sketch, GitHub traffic begins and ends at the MCP server, which then passes results to the agent.